After updating Claude Code in mid-December 2025, a mobile developer using Opus 4.5 noticed the model was thinking before answering although he had switched nothing on. Claude Code 2.0.67, released December 12, 2025, explained it: thinking mode was enabled by default for Opus 4.5, and its configuration moved to `/config`, which is where he went to adjust it. The release helped with two other annoyances of his. He had been scrolling a long list of permission rules, and `/permissions` gained search, opened with the `/` keyboard shortcut, for filtering rules by tool name. He had also wondered why one of his machines never updated itself, and `/doctor` began showing the reason the autoupdater is disabled.